After a disappointing quarter, the founder of a small payroll company keeps hearing different explanations from her three sellers. One blames price, another blames timing, and she wants to see what the finished deals have in common. The `win-loss-review` skill in Anthropic's knowledge-work-plugins sales plugin is built for that question. It finds patterns in recently closed deals and reports three things: where deals are lost, which objections are common, and what wins.

The skill belongs to the plugin's "Pipeline and forecast" group. She can trigger it with a matching request or call it directly by name. The plugin works with tools her team already uses, such as its CRM (the system that holds deal records), or with files she uploads when nothing is connected.